**Q: `/design-sync` only offers to build locally and never publishes. Yesterday it quit saying it couldn't reach standalone projects. Should I keep retrying?**

Retrying isn't the fix. Those two symptoms, along with a message that it can't publish, mean a requirement for publishing your React components as a Design System artifact on claude.ai is missing. Check these in Claude Code:

- Your version, and any telemetry or feature-flag variables you set
- That the session is local and artifacts are available for your plan and sign-in
- Organization settings, for a first artifact on Team or Enterprise
- Owner or editor access and no public link, for an existing artifact
- The size limits

Fix what's missing, then start a new session and run `/design-sync` again.